**The 31-day window for Claude API cost queries**

A single cost query in the Claude API covers 31 days at most, and grouping by `claude_project_id` or by a tag can shorten that ceiling. If no end is supplied and no `time_bucket_width` is set, the range stops at the current time or 31 days after `starting_at`, whichever comes first. An explicit end is mandatory with `time_bucket_width`, and Project or tag grouping can make it mandatory too. The end moment itself is excluded. The parameter that carries it on the beta Get Cost By Dimension endpoint, `GET /v1/organizations/analytics/cost`, is `ending_at`.